**What happens when a request names no effort level**

A Claude Messages API request that says nothing about effort still runs at some level on supported models, because the feature is always on. The level applied is whatever that model uses by default. To control how many tokens Claude spends, a developer supplies a value on the request itself. The field is `effort` inside `output_config`, written in the Python SDK as `output_config={"effort": "medium"}` in the `client.messages.create` call.